# Decision guide: which authentication method fits your plugin's MCP server?

A Claude Code plugin that connects to a Model Context Protocol (MCP) server has to prove who the user is. The authentication reference in the plugin-dev toolkit's mcp-integration skill (repository anthropics/claude-plugins-official) matches methods to kinds of server. These questions follow its advice.

**Is it a cloud service with OAuth?** Use OAuth, which the reference calls the easiest option for users. A server entry that used to send `"Authorization": "Basic ${BASE64_CREDENTIALS}"` can drop that header and keep only a type and an address:

```json
{
  "type": "sse",
  "url": "https://mcp.example.com/sse"
}
```

The reference lists four gains from this change: better security, no credential management, automatic token refresh and scoped permissions.

**Is it an API service?** Send a Bearer token in the `Authorization` header.

**Is it a stdio server?** Pass credentials through environment variables.

**Is the auth flow complex?** Use dynamic headers, which come from a script named in the `headersHelper` field. A JWT token is one example. A script such as `generate-jwt.sh` creates the token with a library or an API call and prints the `Authorization` header as JSON, with the token after `Bearer`. The configuration points to the script:

```json
{
  "headersHelper": "${CLAUDE_PLUGIN_ROOT}/scripts/generate-jwt.sh"
}
```

**Does the service require client certificates?** Some enterprise services use mutual TLS (mTLS), which MCP configuration does not support directly. The workaround is a stdio server that handles mTLS itself. In the reference's example, the command is `${CLAUDE_PLUGIN_ROOT}/servers/mtls-wrapper`, it receives `--cert` and `--key` arguments filled from `${CLIENT_CERT}` and `${CLIENT_KEY}`, and the target address arrives as `API_URL` in `env`.